**Q: I assume Claude spots duplicate and uncategorized entries from a transaction-level QuickBooks report at month end, not from the P&L. Is that correct?**

Yes. In the month-end-prep skill of Anthropic's small-business plugin (anthropics/knowledge-work-plugins), that work relies on the QuickBooks **Transaction List by Date** report, or an equivalent, pulled for the target month. The skill's QuickBooks reference calls this the transaction register and describes it as "the line-item detail used for uncategorized flagging and duplicate detection."

The skill also has Claude pull the Profit and Loss report, but the fields it takes from that report are summary figures such as `TotalRevenue` and `NetIncome`. The register is where fields like date, type, amount, account and vendor appear for individual transactions.